An online shop's support agent can issue refunds, and a supervisor clicks yes or no on each one in a dashboard. The developer has the buttons working but wonders how the decision gets back to the agent. He has considered sending a chat message that says "approved."

In Claude Managed Agents, the answer to a tool call that needs approval is a `user.tool_confirmation` event. A call needs one when its tool-use event arrives with `evaluated_permission` set to `"ask"`. The reply names that event's ID in `tool_use_id` and carries `"allow"` or `"deny"` in `result`. With the Python SDK's beta sessions API, where `call` is the tool-use event:

```python
reply = {"type": "user.tool_confirmation", "tool_use_id": call.id, "result": "allow"}
client.beta.sessions.events.send(session.id, events=[reply])
```

For a rejected refund, `result` is `"deny"`. In a session created with async tools, where the agent continues while calls wait, the reply can be sent while the session is `running`.